**I'm new to this. My Claude Managed Agents agent has web search and web fetch turned on. Can I keep it to certain websites?**

Yes. In Claude Managed Agents (beta), each web tool takes an allowlist called `allowed_domains`. The Java and PHP SDKs name it `allowedDomains`, while C# and Go name it `AllowedDomains`. Put a list on each of the two tools:

- On `web_fetch`, list only the sites the agent needs.
- On `web_search`, list the sites you want results from.

A support agent that reads your help center, for instance, would have that site on its `web_fetch` list. The web tools run on Anthropic's servers, so with a self-hosted sandbox your firewall does not limit them, and their domain lists are the way to restrict them.